An assistant built on the Claude API might offer `search_database` and `send_email`, and its developer might want to see each search result before any email call is requested. Left at the defaults, Claude can request both tools in one response, because several tool calls per response are permitted. The developer removes that possibility by adding `"disable_parallel_tool_use": true` to the request's `tool_choice` value, the setting that governs tool use. Claude then uses at most one tool per response. The flag is not tied to a particular `tool_choice` type, since any of the values can hold it.